**Sessions with async tools: what a pending confirmation does not stop**

Sessions with async tools in Claude Managed Agents (beta) let the agent continue its other work while one tool call waits for your confirmation. Since the session may still have things to do, `session.status_idle`, the event that normally lists waiting calls, might never be emitted. Treat the call's own tool-use event (`agent.tool_use`, `agent.mcp_tool_use` or `agent.custom_tool_use`) as the request. When it arrives with `evaluated_permission` set to `"ask"`, send a `user.tool_confirmation` whose `tool_use_id` is the ID of that event.